An integration test for a plumbing-supplies ordering assistant on Claude Models on Google Cloud (Anthropic managed) assumes that a flagged chat with nothing saved behind it always gives "not found." One run instead returns a response with empty text, and the test fails.

The assumption is too narrow. On Claude Platform on AWS or Claude Models on Google Cloud (Anthropic managed), a Safety Cases API message read (a request to read a flagged message) for a message with no stored copy can return either a 404 error or no content, where `details.content` is `null`. The developer's code has to accept both outcomes. On these platforms, a lasting 404 can also occur when the message was sent before message reads became available there. After checking the limits on message reads and retrying later, he investigates such messages through a Transcript or his own logs.